**In Go I capitalized everything and tried `client.Beta.Sessions.Create` for Claude Managed Agents. Compile error. What's the naming rule?**

Capitalizing gets you the namespace, `client.Beta.*`, but the Go SDK also names some methods differently from Python and TypeScript:

- `create` is `New`
- `retrieve` is `Get`
- `stream` is `StreamEvents`
- `mcp_oauth_validate` is `McpOauthValidate`

The call you want for creating a session is `client.Beta.Sessions.New`, and fetching an agent is `client.Beta.Agents.Get`. A few more examples:

```
client.Beta.Environments.New
client.Beta.Sessions.Events.StreamEvents
client.Beta.Vaults.Credentials.McpOauthValidate
```

Methods like `update`, `list`, `delete` and `archive` do follow your guess: `Update`, `List`, `Delete`, `Archive`.